Someone whose Claude Code mod did not load can check `/plugin` for the line `hooks module left out by cc-plugin-sec-default`, which also shows on screen if the mod was running or the session hot-reloads its folder. A plain `-p` run puts it only in the debug log, even though the mod was kept out all the same. The debug log also names the cause: `mods are limited to your organization's by policy (allowManagedModsOnly); <plugin> was not loaded`. Both messages point to the `sec-default` plugin's `allowManagedModsOnly` option.